Three months after his company approved Claude Code, Rafael, who leads developer tooling, finds that few engineers use it. The company's development environment is heavily customized, and getting set up means following a long wiki page of manual steps that most people abandon halfway.

For organizations with a custom development environment, the recommended fix is to simplify deployment: building a "one click" way to install Claude Code is key to growing adoption across the organization. Rafael folds the wiki's steps into a single installer that his team maintains.

With that in place, the rollout becomes short. He shares the installation instructions, and each team member installs Claude Code and authenticates with their own credentials. His team then adds CLAUDE.md files, which help Claude Code understand the codebase and coding standards, to the repositories.